**Q: I'm faculty and like to read the contract before relying on a tool. Which agreement covers my use of Claude for Education, and where do I get the details?**

Your use of a Claude for Education plan account is governed by the agreement between Anthropic and your university. For the details of that agreement, contact your Claude for Education administrator. Reading Anthropic's consumer documents will not answer the question, since the Anthropic Consumer Terms of Service and Privacy Policy do not apply to use of the Claude for Education plan where Anthropic acts as the data processor. Separately from the agreement with Anthropic, your university may also have internal policies of its own on using Claude for Education.